A video-publishing company uses Claude Platform on AWS. Its agent starts long transcoding jobs, and editors complain that they can't ask for a caption draft until the job ends. The developer needs to choose a model before fixing this.

The fix is async tools in Claude Managed Agents, which let the conversation go on while a tool call runs. On Claude Platform on AWS the feature is in beta and supports 11 models: Claude Fable 5.2, Claude Fable 5.1, Claude Fable 5, Claude Opus 5.6, Claude Opus 5.5, Claude Opus 5, Claude Opus 4.8, Claude Sonnet 5.6, Claude Sonnet 5.5, Claude Sonnet 5, and Claude Haiku 5.5.

After picking from that list, the developer sends the beta header `managed-agents-2026-04-01` and sets `async_tools` to `{"type": "enabled"}` at session creation.